**I've got an Admin API key for our org, so I figured I could use it to enable a federation rule for a workspace. Is that right?**

No. The Claude API's Add Federation Rule Workspace endpoint, `POST /v1/organizations/federation_rules/{federation_rule_id}/workspaces`, refuses Admin API keys. What it wants is an OAuth access token that carries the `org:admin` scope, and there are two ways to get one. The first is to log in with the `ant` command:

```bash
ant auth login --scope org:admin
```

The second is to obtain the token through a workload identity federation rule. Whichever route you take, send the token as the bearer value in the `Authorization` header when you enable the rule for the workspace.